**On-call runbook: an async tools session has gone quiet**

Use this when a Claude Managed Agents (beta) session created with async tools shows no progress. In such a session, the agent makes tool calls from short scripts and doesn't pause for their results, and your client answers calls from an event stream.

**Step 1: See whether the stream is still connected.** A clean end doesn't signal finished work. The server can end a stream with no error once several minutes pass without an event, and connections also drop. Reconnect to the session. To decide what still needs doing, consult the client's durable records: each call's ID should have been stored before the call started and each result before it was sent, somewhere that survives a client restart.

**Step 2: Look for answers that the client is sitting on.** If the client collects calls and replies only when more have arrived, it may be waiting for a call that the server is withholding until earlier calls are answered. Send the outstanding answers now.

**Step 3: Don't take `running` at face value.** The agent may have stopped on a model refusal or an error. Scripts left open can keep the session `running` with the agent no longer at work.

**Step 4: Check for calls that the server closed.** An interrupt is one event that can close a call while your code is executing it. Look for the error result that the server writes for the call. The server ignores whatever result you send for it. Closing doesn't stop your code, and a self-hosted worker can still run the call, so confirm on your side whether the tool's action took place.